Before a webview controller is pushed or presented with the campaign URL, its message handlers should be in place. Registration comes first and navigation comes second. That ordering makes up steps three and four of a seven-step sequence, the iOS WKWebView lifecycle, found in the virtual-agent skill of the partner-built Zoom plugin for Claude in Anthropic's knowledge-work-plugins GitHub repository.